`anthropic.Anthropic()`, called without arguments in the Anthropic Python SDK, can manage Claude Platform workspaces when `ANTHROPIC_API_KEY` holds an Admin API key. The Admin API workspace methods are on `client.organization.workspaces`:

```python
import anthropic

client = anthropic.Anthropic()

workspace = client.organization.workspaces.create(name="Production")
for ws in client.organization.workspaces.list(limit=10, include_archived=False):
    print(ws.id, ws.name)
```

The `.archive(workspace_id)` method lives there too, and archiving can't be undone. Other SDK languages spell the namespace differently. Go and C# use `client.Organization.Workspaces`, Java and Rust use `client.organization().workspaces()`, and PHP uses `$client->organization->workspaces`.